The Databricks setup for Claude that Claude Academy describes consists of three Databricks servers, and each one is added as a separate connector. The Functions Server gives access to Unity Catalog functions for calculations, business logic and data transformations. The AI Search Server enables semantic search across indexed documents and datasets. The Genie Agent Server translates natural language into SQL queries for one Genie Agent, which was formerly called a Genie Space.